**Idle-session cleanup in the Kubernetes chart for self-hosted Claude Managed Agents: on by default? Which knob?**

It's off by default. The setting is `dispatcher.retentionDays` in `cma-values.yaml`, and the chart ships it as `0`, which disables it. It is meant for sessions that nobody archives. With a number of days set, the dispatcher (the component that gives each session its sandbox pod) can delete a session's `/workspace` volume once that session's sandbox has been stopped for that many days.

Look at your backlog before applying it, because stopped days from before the change count too. A sandbox that has been stopped for 40 days already qualifies under a value of 30, and deletion can start within about 5 minutes after you apply the value.